A catering company's unattended nightly job lets a Claude Managed Agents (beta) agent call the company's price lookup during workflow runs, the multi-piece jobs of dynamic workflows. To stop hangs, a developer proposes approving every tool call automatically.

The client should branch on `evaluated_permission` instead. A custom tool call with `allow` is answered on arrival; a 400 refusal is logged and the loop goes on. In Python, where `call_tool()` is the company's own function returning text:

```python
match event.type:
    case "agent.custom_tool_use" if event.evaluated_permission == "allow":
        result = call_tool(event.name, event.input)
        try:
            client.beta.sessions.events.send(
                session.id,
                events=[{
                    "type": "user.custom_tool_result",
                    "custom_tool_use_id": event.id,
                    "content": [{"type": "text", "text": result}],
                }],
            )
        except anthropic.BadRequestError as error:
            print(f"Answer to {event.name} refused: {error.message}")
```

An `agent.tool_use`, `agent.mcp_tool_use` or `agent.custom_tool_use` with `ask` waits indefinitely until answered, so it needs its own branch. Unattended, that branch denies. It never allows every call, which would turn `always_ask` into always allow.